A person shopping for groceries through Claude may want to see which grocery retailers are available, look through products, and put together a private cart that can be edited afterward. The Claude marketplace lists a plugin for these tasks, named Shipt. Its listing states that it helps with each of them and that it also helps the user continue checkout in the Shipt shopping experience.